Tasks, and scheduled tasks in either tab, get no approval prompts in Claude Desktop 19.9903.1 or later on an LLM gateway when they would have switched from the model provider's Auto mode review to Claude Code's built-in safety check after that check ends for all organizations. Claude Desktop refuses actions that need a review and asks no one. In a task, every shell command in Auto mode is among the refused actions. If Claude keeps trying actions that need a review, the task's turn or the scheduled task's run stops.